`AskUserQuestion` is the tool an agent uses to ask the user for decisions as structured questions with concrete options, in place of free-text prose. One call can batch several decisions. In the Claude API skill's `latency-optimize` workflow, it is used for choices such as the cost limit or which result to apply. There, each question gets two to four options, with the recommendation listed first and labelled "(Recommended)", except for the workflow's questions about restrictions, which use "(Default)".